The founder of a board-game rulebook editor believes that handling 600,000-token campaign books requires the most expensive model, and has budgeted accordingly.

Size does not separate these models. Claude Haiku 5.5, Claude Sonnet 5.6, Claude Opus 5.6, and Claude Fable 5.2 all have a 1M token context window and a 128K max output on the synchronous Messages API. What changes is the base price per million tokens:

| Model | Input | Output |
| :-- | :-- | :-- |
| Claude Fable 5.2 | $8 | $40 |
| Claude Opus 5.6 | $4 | $20 |
| Claude Sonnet 5.6 | $2 | $10 |
| Claude Haiku 5.5 | From $0.10 | From $0.50 |

The campaign books fit in any of the four. The word "From" matters for this product, because Claude Haiku 5.5 prompts over 100,000 tokens are priced at $0.50 input and $2.50 output.